# Mapping and comparing requirements in the policy-diff skill

The regulatory-legal plugin in Anthropic's claude-for-legal repository includes a skill called `policy-diff`, which compares a regulatory change with a company's indexed policy library. Once the discrete requirements have been extracted from the regulation, the skill directs Claude through two connected steps, mapping and diffing.

**Mapping.** Each requirement is paired with the closest indexed policy, and the pairing takes one of three forms. A *direct hit* means that a policy explicitly covers the topic. An *indirect* hit means that a policy covers a related topic and the requirement is a new sub-issue. *No match* means that no policy addresses the requirement, so the gap is recorded as "policy doesn't exist".

**Diffing.** Direct and indirect hits move on to a comparison. Claude is told to read the policy and write one block per requirement. The block states what the new rule requires, quotes the relevant excerpt of the policy together with the policy's name and last-updated date, and then gives the gap, the change needed and the policy owner taken from the library index.

The gap receives one of three ratings. None applies when the policy already covers the requirement. Partial applies when the policy addresses one part of it but not another. Full applies when the policy contradicts the requirement or doesn't address it.

The "change needed" line has its own standard, which is that it must be specific. The skill contrasts an acceptable entry, "add a paragraph on X", with an unacceptable one, "update the policy".